Your sandbox image and runtime, in a self-hosted Claude Managed Agents (beta) setup, are where tools run, and Anthropic inspects neither of them. Anthropic cannot verify your worker build, so a supply-chain compromise in the image is not detectable from Anthropic's side. Image quality and runtime hardening belong to you. Recommended practices include dropping unnecessary Linux capabilities, running as a non-root user, and using a read-only root filesystem.